**Q: I'd like to find out which environment our Claude Code cloud sessions use by default. Where does that show up, and what if I get null?**

The Claude Compliance API exposes it through `GET /v1/compliance/organizations/{organization_id}/settings`. Find the string setting `claude_code_default_worker_environment_id`, which holds the ID of the default environment for Claude Code cloud sessions and corresponds to the admin setting "Default environment". A null means that no value is configured:

```json
{"type": "string", "name": "claude_code_default_worker_environment_id", "value": null}
```

A second string setting, `claude_code_default_worker_pool_id`, shares the "Default environment" admin label. That one holds the ID of the default pool of self-hosted runners for Claude Code cloud sessions, so match on the exact `name`.